The sync worker behind a concert-ticketing assistant retries every `409` in the same way, and some jobs keep failing. It edits the venue notes that the agent holds on Claude Managed Agents, and its handler looks only at the status code.

Memory stores (public beta, `agent-memory-2026-07-22`) hold text files called memories, and the host-side calls that write them return two different `409` errors:

- `memory_path_conflict_error` means the target `path` is already occupied. It comes from `memories.create`, or from a rename through `memories.update`. On `memories.create` it includes `conflicting_memory_id`.
- `memory_precondition_failed_error` means the `content_sha256` precondition passed to `memories.update` did not match.

The worker should tell them apart by error name. After a failed precondition, it re-reads the memory and retries against fresh state. After a path conflict, it picks a different path or changes the existing memory with `memories.update`, using that memory's ID.